## How many streams does a three-turn tool job produce?

Three: one for each turn. When the beta tool runner in the Claude API's Python SDK is started through `client.beta.messages.tool_runner(..., stream=True)`, the item that its loop hands over is a stream, and the events of that turn come out of it one at a time. Code that needs the whole turn, for instance to read its `stop_reason`, does not have to assemble the events by hand. The stream accumulates them, and `get_final_message()` supplies the result.

```python
for turn_stream in runner:
    for event in turn_stream:
        ...
    print(turn_stream.get_final_message().stop_reason)
```